`Anthropic::BedrockClient` is meant for the `InvokeModel` API on Amazon Bedrock's `bedrock-runtime` endpoint, and it requires the `aws-sdk-bedrockruntime` gem. Its counterpart in the Anthropic Ruby SDK, `Anthropic::BedrockMantleClient`, is meant for the `bedrock-mantle` endpoint and requires `aws-sdk-core`. Both classes call Claude on Amazon Bedrock, and each is paired with its own endpoint.